A records manager at a property rental platform has been told to keep part of a departing tenant's file despite his request to erase it. All she has heard is that the company is legally required to.

The dsar-response skill in Anthropic's privacy-legal plugin, from the claude-for-legal repository, would not stop there. It says to document every exemption claimed in a Data Subject Access Request (DSAR), because if a regulator asks why something wasn't deleted, "we had a legal obligation" needs a citation. The skill lists recurring questions to work through. Does the record contain other people's data that must be redacted before production? Does a specific legal retention obligation block deletion, and what is the cite? Does an active litigation hold cover this individual's data? Do backup rotation or technical-feasibility accommodations need documenting? Those accommodations are not to be used as a general excuse.